A crossword publisher is shutting down its clue-checking agent, and the obvious plan is to remove the Helm releases and let everything else follow. With self-hosted Claude Managed Agents on Kubernetes, that plan leaves stragglers: `helm uninstall` doesn't stop the sandboxes that the dispatcher made for sessions, and they lose their network access.

Sandboxes therefore go before charts. If a tool such as Argo CD manages the deployment, turn off its automated sync permanently. Copy any session files worth keeping, since the uninstall deletes them. Then stop the dispatcher, which creates the session sandboxes, and delete what it leaves:

```bash
kubectl -n cma scale deployment/cma-dispatcher --replicas=0
kubectl -n cma delete sandboxwarmpools --all
kubectl -n cma delete sandboxclaims --all
```

A GKE cluster needs one more command:

```bash
kubectl -n cma delete sandboxes --all
```